"Agents and workflows" is the last teaching module before the final assessment in the Claude Academy course "Building with the Claude API". It starts with a lesson of the same name and continues with Parallelization workflows, Chaining workflows, Routing workflows, Agents and tools, Environment inspection and Workflows vs agents. A quiz on Agents and Workflows ends the module.